A dance studio's enrollment bot builds its function list from a config file in which each row has a "load later" checkbox. An administrator ticked every row, including the one for the lookup helper that finds the other functions.

With Claude Platform's tool search tool (Claude 4.5 and later models), a request cannot defer everything. At least one tool must stay non-deferred, meaning it lacks `defer_loading: true`, and normally that is the tool search tool itself. The flag should never be set on the search entry, which stays in this form:

```json
{
  "type": "tool_search_tool_regex_20251119",
  "name": "tool_search_tool_regex"
}
```

Claude's starting context holds the tool search tool plus any other non-deferred tools. If the studio also unticks its timetable function, Claude begins with those two and discovers the rest by searching.